**Getting a 404 from the plugin shares endpoint for a plugin our organization owns. The ID is right. Why?**

That 404 is expected. In the Claude Plugins API for Claude Enterprise organizations, shares exist only on member-owned Plugins, where the owning member shares the Plugin with the whole organization, an RBAC Group, or one member. An organization-owned Plugin has installation settings in place of shares, so `GET /v1/organizations/plugins/{plugin_id}/shares` answers 404 for it even when the `plugin_` ID is valid.

If the Plugin is actually member-owned, check the `organization_id` query parameter next. Passing an organization that your key is not allowed to read also produces a 404 on this endpoint.